**Where does a Claude Code review actually execute, on my laptop or on Anthropic's servers?**

That depends on the command. `/code-review` runs locally, inside your Claude Code session. `/code-review ultra` starts ultrareview, a research preview feature that runs in a cloud sandbox on Anthropic's infrastructure, so your terminal stays free while it works. Because it is a cloud session, it requires signing in with a claude.ai account.

In some setups the ultra command falls back to a local review in your session. This happens on Amazon Bedrock, Google Cloud's Agent Platform, and Microsoft Foundry, where ultrareview isn't available, and on Team and Enterprise plans with a Claude Code version earlier than v2.1.321.